**I keep seeing "enforcement action" around Claude Platform user profiles. If one customer gets hit with that, does my whole app go down?**

No, your other end customers' requests aren't affected. An enforcement action is a restriction or a ban that Anthropic places on a single user profile, the record you create for one end customer. For as long as the action is open, Anthropic can refuse some or all of the inference requests that carry that profile's ID.

Suppose you serve two companies, each with its own `uprof_` ID, and Anthropic opens an action on the first. Requests sent with the first ID may be refused, while that action has no effect on requests for the second company.